**Why an uploaded file is missing from the turn's trace**

Marta is building a dashboard that shows, step by step, what happened after an analyst asked Claude something in Excel. Her view displays the request and the work that followed, but the PDF the analyst attached appears nowhere in it.

Her data comes from the custom OpenTelemetry collector of Claude for M365, available to Claude Enterprise organizations and direct-provider deployments (Amazon Bedrock, Google Cloud Vertex AI, Microsoft Foundry, or an LLM gateway). With a collector configured, the add-in sends trace data for every user turn. Each turn is a tree of spans, the individual records of a trace, and the tree covers the prompt, model calls, tool executions, and context compaction.

Uploads sit elsewhere: each uploaded file has a span of its own, outside that tree. Marta needs to query the `file.upload` spans separately instead of walking down from the turn's root span, `agent.query`.